**`claude_plugin_served_version_updated`**

`claude_plugin_served_version_updated` is an activity type in Anthropic's Compliance API that records an update to a plugin's served version. It covers three kinds of event: an administrator or the owner chose a version, a saved or synchronized version became the served version, or an accepted library submission was published into the plugin. The `trigger` field states the cause with one of five values: `library_publish`, `manual`, `marketplace_sync`, `save` or `unspecified`. This request filters the feed to the type:

```
GET /v1/compliance/activities?activity_types[]=claude_plugin_served_version_updated
```